**New to this. Fable is included on my Pro plan for launch week, so is Claude already using it in my chats?**

Only if you pick it. During the Claude Fable 5.2 launch week (November 9 through November 16, 2026 at 11:59 pm PT), Pro plans and standard seats on Team plans keep their existing default model. Choose a Fable model from the model picker to use one.

Fable 5.2, Fable 5.1, and Fable 5 consume usage limits faster than other Claude models, and the included allowance is capped at 50% of your weekly limits, so check Settings > Usage regularly. If your Fable usage runs out before the week ends and you received a Fable limit reset, use it to get the spent Fable usage back.